`ant apply` has a built-in guard against simultaneous runs, but it is narrow: the `ant` CLI blocks a second run only if one user starts both on one machine with the same lockfile (`claude-lock.json`). Since applies to Claude API resources should happen one at a time, a GitHub Actions job adds its own serialization through `concurrency`. It also checks out `ref: main`, so a run that waited in the queue starts from the lockfile commit its predecessor pushed.

```yaml
jobs:
  apply:
    concurrency: ant-apply
    steps:
      - uses: actions/checkout@v5
        with:
          ref: main
```